**How much to stake on a prerelease feature**

The founder of a camera-rental chatbot wants to retire the current way of charging shops for Claude usage next month and rely entirely on having each shop's own Claude organization pay.

The capability is Linked billing, and its status argues for caution. It is in beta on the Claude API and is built on Claude Platform OAuth, a Beta Service. That means prerelease software: endpoints, parameters and behavior can change while the beta lasts, and it might not be suitable for production use. It is provided under the company's agreement with Anthropic, such as the Commercial Terms of Service, together with the Service Specific Terms. The founder can read those terms, try the flow on a test customer (a second Claude organization that the company owns) and budget for code changes before switching over.